`JsonSerializer.Deserialize` in C#, `json.Unmarshal` in Go and Jackson's `ObjectMapper.readTree` in Java do the same job in raw-schema requests for Claude structured outputs, the feature that makes a response follow a JSON schema. Each SDK sends the schema with an ordinary Messages create call. The application then locates the text content block and decodes its text with one of these functions.

```csharp
var contact = JsonSerializer.Deserialize<JsonElement>(textBlock.Text);
```

```go
json.Unmarshal([]byte(variant.Text), &contact)
```

```java
JsonNode contact = new ObjectMapper().readTree(json);
```

The TypeScript SDK takes another route: `client.messages.parse()` hands back the decoded object in `response.parsed_output`.